# Metadata precedence between a marketplace entry and plugin.json in Claude Code

A Claude Code plugin can be described in two places. The first is its manifest, the `plugin.json` file in the plugin's `.claude-plugin/` directory. The second is its marketplace entry, the record a marketplace keeps for the plugin, which accepts most manifest fields along with fields of its own. When both exist and disagree, Claude Code has to choose a value.

For components, the entry's `strict` field governs the outcome. It defaults to `true` and decides whether the entry may add components, such as commands, agents or skills, to a plugin that has its own `plugin.json`. Four kinds of metadata sit outside that mechanism: `defaultEnabled`, the display fields, `version` and `name`. Each follows a fixed rule, and changing `strict` doesn't alter it.

The rules do not all favor the same file. `defaultEnabled` and `version` show the contrast:

| Field | Manifest value | Entry value | Value used |
| :- | :- | :- | :- |
| `defaultEnabled` | `true` | `false` | `false`, from the entry |
| `version` | `"1.2.0"` | `"1.3.0"` | `"1.2.0"`, from the manifest |

With `defaultEnabled`, the marketplace entry has the final say. A plugin author can write `true` in `plugin.json`, and a marketplace owner's `false` replaces it, whether the entry sets `strict` to `true` or to `false`.

With `version`, the priority is reversed. The value in `plugin.json` overrides the one in the entry, again under either `strict` setting. A marketplace owner who has learned that the entry wins for `defaultEnabled` and for display fields such as `displayName` should not extend that expectation to the version, because there the manifest is the authority.